**We're pinned to `claude-opus-4-5-20251101`. Must we upgrade to stream?**

*A teammate says only the latest Claude models can stream Messages API responses.*

Your teammate is mistaken: `claude-opus-4-5-20251101` supports streaming. The models that support Messages API streaming are:

- Fable: `claude-fable-5-2`, `claude-fable-5-1`, `claude-fable-5`
- Mythos: `claude-mythos-5-2`, `claude-mythos-5-1`, `claude-mythos-5`, `claude-mythos-preview`
- Opus: `claude-opus-5-6`, `claude-opus-5-5`, `claude-opus-5`, `claude-opus-4-8`, `claude-opus-4-7`, `claude-opus-4-6`, `claude-opus-4-5-20251101`
- Sonnet: `claude-sonnet-5-6`, `claude-sonnet-5-5`, `claude-sonnet-5`, `claude-sonnet-4-6`
- Haiku: `claude-haiku-5-5`, `claude-haiku-4-5-20251001`

With any of these, set `"stream": true` when creating the Message, and the response comes back incrementally as server-sent events.